**`UnsupportedMCPValueError`**

`UnsupportedMCPValueError` is the error raised by the Anthropic SDK's client-side MCP conversion functions, the helpers that turn Model Context Protocol (MCP) tools, prompt messages and resources into Claude API types. It signals that an MCP value isn't supported by the Claude API. Three languages name it differently. The Go SDK calls it `UnsupportedValueError` and returns it as an error instead of throwing it. The Java and C# SDKs both throw `AnthropicInvalidDataException`.